# Code review: a wildcard `allow` in a local Microsoft 365 connector entry

**Change under review.** An administrator maintains the local Microsoft 365 connector for Claude Desktop, which is configured as an entry in `managedMcpServers`. The entry's `scope` lists `Files.ReadWrite.All` and `Sites.ReadWrite.All`. Its `toolPolicy`, the map that sets tools to `allow`, `ask`, or `blocked`, is:

```json
{
  "toolPolicy": {
    "*": "allow"
  }
}
```

Devices are about to update to Claude Desktop 19.9903.0.

**Comment 1: new tools arrive under existing scopes.** Version 19.9903.0 added `sharepoint_create_sharing_link` under `Files.ReadWrite.All`, and `sharepoint_create_list_item`, `sharepoint_update_list_item`, and `sharepoint_delete_list_item` under `Sites.ReadWrite.All`. They appear as each device updates, and this wildcard lets Claude call them in the Claude tab without asking. Any tool that should stay off needs `"blocked"` before the update.

**Comment 2: the wildcard also permits publishing.** From 19.9903.0, Claude publishes an HTML page by saving it into a SharePoint site's pages library with `sharepoint_upload_file` or `sharepoint_update_file`. The site's owner may first need to allow HTML files there. An `"allow"` by name or by `"*"`, even one written earlier, removes the prompt once the device updates.

**Comment 3: files from the device.** With either tool allowed, Claude saves a device file without asking in the Claude tab, and can replace a shared file with content it hasn't read.

**Suggested revision**, which turns off list-item deletion and makes Claude ask before it uploads, updates, or publishes:

```json
{
  "toolPolicy": {
    "*": "allow",
    "sharepoint_delete_list_item": "blocked",
    "sharepoint_upload_file": "ask",
    "sharepoint_update_file": "ask"
  }
}
```

If the goal is no publishing at all while file saving continues, set `sharepoint_get_lists` to `"blocked"`. That setting takes away the SharePoint list tools too.